**One desktop launch error, three wordings**

Ingrid maintains her team's internal help page and has three screenshots of Claude Code failing to open the desktop app, each worded differently. She wonders whether they are separate problems.

They are one error: after `/desktop` or `claude --desktop`, Claude Code couldn't open Claude Desktop. The wording depends on the Claude Code version:

- From v2.1.285, `Couldn't open Claude Desktop` shows the failed command in parentheses and ends `Open Claude Desktop and try again.`
- Before v2.1.285, the message ended `Open Claude Desktop and run /desktop again.`
- Before v2.1.275, the message was `Failed to open Claude Desktop. Please try opening it manually.` and didn't say what failed.

Ingrid files all three under one entry, with the fix of opening Claude Desktop manually and then running `/desktop` or `claude --desktop` again.